Before a plant can round up suspect parts, it needs to know how many it is looking for. That dependency explains why scope has to be settled ahead of containment: the suspect quantity determines the size of the search. Anthropic's Claude for Manufacturing plugin builds this two-step sequence, scope and then containment, into the way its `ncr-writeup` skill handles a nonconformance.